Values files drive a Kubernetes rollback of self-hosted Claude Managed Agents. The old server can't start with a setting from a later release, so it needs the files it had before the upgrade. First, save a copy of the new release's values files, because repeating the upgrade overwrites them. Then put the old server values file and each old sandbox values file in the top directory of the old release's archive.